A reviewer on a car-wash loyalty app reads `"token_lifetime_seconds": 600` in the team's Claude API configuration and concludes that Microsoft Entra tokens now expire after ten minutes. He proposes a timer in the Azure Kubernetes Service pod to renew credentials before each expiry.

Neither the conclusion nor the timer is needed. In Workload Identity Federation, two tokens are involved: the Entra token that the pod presents, and the Anthropic access token returned by the exchange at `POST /v1/oauth/token`. The field sits on the federation rule, the record that matches the Entra token's claims, and it governs only the second token. With `600`, the Anthropic access token lasts 600 seconds, and the Entra token's lifetime is unaffected.

The Anthropic SDK refreshes the access token on its own, so the application needs no renewal loop.